**Q: AWS Data Analytics plugin for Claude: ingestion from Snowflake and BigQuery is covered, correct? And ordinary relational databases?**

Correct on both counts, according to the plugin's listing in the Claude marketplace. Ingestion here means bringing data in from another system. The listing for AWS Data Analytics names Snowflake and BigQuery as ingestion sources, alongside Amazon Redshift and DynamoDB. It also lists databases reached through JDBC (Java Database Connectivity), and it gives five of them by name: Oracle, SQL Server, PostgreSQL, MySQL, and RDS. A team with data split between a PostgreSQL database and a Snowflake account would find both systems among the sources that the listing describes.